# Handover memo to a new Organization Admin: EFS duties

You are taking over administration of our Claude organization, and Enterprise Frontier Safeguards (EFS) is the open item. EFS provides Zero Data Retention (ZDR) to eligible organizations that use Claude's most capable models. Treat it as a beta feature. Its availability rests on our agreement with Anthropic, such as the Commercial Terms of Service, the Service Specific Terms and the Internal use only terms.

Start at the Programs page in the Claude Console, https://platform.claude.com/settings/programs. An absent **Enterprise Frontier Safeguards** entry means that we have to apply. When Anthropic has confirmed our eligibility, accepting the terms on that page is a job for your role, the Organization Admin.

On Claude Platform you then enable EFS workspace by workspace. Switching on one workspace alters none of the others, and that includes any on Legacy ZDR. Inside the workspace you switch on, EFS governs every request to every model, even models with no data retention requirement.

Colleagues on other platforms follow different routes:

- With Legacy ZDR on Claude Platform on AWS or on Claude Models on Google Cloud (Anthropic managed), they create a new workspace and pick **Enterprise Frontier Safeguards** during creation.
- On Claude Models on Google Cloud (Google managed), access comes from our Anthropic account team.
- On Amazon Bedrock, AWS provides access.

Tell teams that EFS begins when the configuration takes effect. It doesn't cover earlier traffic, and older data stays where it was written until it expires.